**`cacheScope` is not access control**

`cacheScope`, the Model Context Protocol (MCP) caching hint with the values `"public"` and `"private"`, tells clients who may cache and reuse a response. It is not sufficient as a security barrier. The 2026-07-28 specification sets two firm requirements for server implementors: they MUST apply appropriate per-primitive access controls, and they MUST NOT depend on `cacheScope` alone to prevent unauthorized access to primitives such as tools, prompts and resources.